**Q: Building a dashboard on the Claude Admin API. Which `status` strings map to the Console's Disable, Re-enable and Delete buttons?**

A: The strings don't all match the button labels on the Claude Console's API keys page. After **Disable**, the Admin API reports the key's `status` as `"inactive"`. After **Re-enable**, it reports `"active"`. After **Delete**, the key is stopped for good, yet the List API Keys endpoint keeps returning it, marked `status: "archived"`.

For your dashboard, that means a key's presence in the List API Keys response doesn't show that it's usable, so read `status` on each entry. An `"inactive"` key was disabled, which can be undone, whereas an `"archived"` key was deleted permanently.